# Sequence: From Config Write to Watchlist Memo in `/regulatory-legal:cold-start-interview`

This timeline covers the middle stretch of the setup interview for the Regulatory Counsel plugin in Anthropic's claude-for-legal repository, starting after the user's role and connected integrations have been established.

**1. Config write.** The skill tells Claude to place three sections, `## Who's using this`, `## Available integrations` and `## Outputs`, directly after the config's first section, following the template. `## Outputs` is already there, so Claude merges into it; the result is a work-product header that depends on the user's role.

**2. Practice setting.** The user chooses among solo/small firm (no hierarchy), midsize/large firm, in-house, government/legal aid/clinic, or a practice that fits none of these. This choice shapes the gap-response process and escalation entries and is recorded under `## Who's using this`.

**3. Escalation question.** In plain English, the skill asks who handles a finding that needs more senior sign-off: a policy gap needing a company decision, a comment letter taking a position on the company's behalf, a material regulatory change that rewrites practice, or a decision above the user's authority. A name, a role (the GC, the CCO, the user's boss) or "I decide myself" are all acceptable. The answer is how the plugin knows when to say "you can handle this" and when to say "loop in [X]."

**4. Part 1, the watchlist (2-3 minutes).** The regulators listed here feed `/regulatory-legal:reg-feed-watcher` and the `reg-change-monitor` agent. Only listed regulators are pulled; anything else stays invisible until pasted in through `/regulatory-legal:policy-diff`.

**5. Memo offer.** When no watchlist or prior gap analysis was uploaded, the skill closes Part 1 by offering a standalone watchlist memo covering the regulators, why each is watched and the feeds behind them, ready to circulate or hand to a new hire.